**Advice text turned into a placeholder**

*We parse what the advisor tells our agent and score it. On a test copy with new models, the parser gets a placeholder, yet the agent still seems well advised. Bug?*

This is expected with certain advisor models. In Claude Managed Agents (beta), the advisor is a second model that the agent consults, and whether your client can read its advice depends on which model fills that role. With some, the agent reads the full advice while the client sees only a placeholder.

Keeping your old advisor may not be possible: the agent's model and the advisor must form a valid pair, and a new agent model might pair only with an advisor of the placeholder kind. Since your scoring code reads the advice, check how consultations work before you change either model in production.